A small game studio keeps its Claude Code runners on one Docker host. Tomás, who looks after it, worries that a runaway script could spawn processes endlessly, and he has been watching `ps` output by hand.

Docker can enforce a ceiling for him. In a Claude Code self-hosted environment, in public beta on Team and Enterprise plans, a runner is the process that starts and supervises cloud sessions on your own machines. On Docker, the runner container's `pids.max` (the file holding a cgroup's limit) is set with the `--pids-limit` flag, or with `pids_limit` in a Compose file:

```yaml
services:
  claude-runner:
    image: <your-registry>/claude-runner:latest
    pids_limit: 2400
```

The 2400 here is only an example value. The limit covers one container and includes threads along with processes, so Tomás should base it on a measured peak for the sessions that the container runs.